**Setting up a Linux SSH host while `downloads.claude.ai` is blocked**

Suppose a firewall blocks `downloads.claude.ai` for both a user's computer and the Linux server that the user wants to work on over SSH. Claude Desktop on third-party (3P) can still prepare that server for an SSH remote session, provided the app was installed with the offline installer. Neither end needs that download address in this setup. The same is not true if the remote machine runs macOS or Windows, because only Linux hosts get this benefit from the offline installer.